**If I join all the Managed Agents deltas together, I get exactly the final text, correct?**

You get a prefix of it, which may or may not be the whole thing. In Claude Managed Agents (beta), `event_delta` events carry preview fragments of an `agent.message`. Concatenating them in arrival order, keyed by `(event_id, index)`, is guaranteed to give a prefix of `content[index].text` in the buffered event.

The preview can stop short because deltas might be shed under load. What you have shown so far matches the beginning of the real text, but the ending may be missing. Render the buffered `agent.message` content when it arrives, and don't assert that the two strings are equal.